# How to declare or import an AWS KMS key with `anthropic_external_key`

These steps use the Anthropic Terraform provider's `anthropic_external_key` resource, which represents an organization's external encryption key config, with a key held in AWS KMS.

**1. Write the resource.** The provider's example usage looks like this, with a sample ARN that you replace with your own:

```terraform
resource "anthropic_external_key" "example_external_key" {
  provider_config = {
    aws = {
      kms_arn = "arn:aws:kms:us-east-1:111122223333:key/abcd1234-5678-90ab-cdef-000011112222"
    }
  }
}
```

**2. Check the ARN.** The `kms_arn` field takes the full ARN of the AWS KMS key. Two restrictions apply on Claude Platform on AWS: an alias ARN is rejected, and your organization's own key has to be a single-Region key.

**3. Decide whether to set `region`.** The `aws` block also accepts `region`. The example leaves it out, and in that case the value is derived from `kms_arn`.

**4. Settle `geo` before attaching a workspace.** This optional argument names the data residency geo, and `"us"` is the only supported value. It can be changed only while no active or archived workspace has the key as its `external_key_id`. Past that point, a changed `geo` still appears as an update in the plan, but the API refuses it and the apply fails.

**5. Import a key that already exists.** An existing external key can be brought under Terraform with `terraform import`, giving the resource address and the key's ID:

```shell
terraform import anthropic_external_key.example_external_key '<external_key_id>'
```